**I'm new to this. I added a third-party connector from the Anthropic Directory on claude.ai, and it comes with skills. Does anyone check them before Claude Code uses them?**

Yes. Anthropic runs a security scan on MCP skills (skills delivered by an MCP server) from third-party Directory connectors that you add on claude.ai. Each version of a skill can load in Claude Code only after its scan finishes, and a version that fails is blocked.

There is an exception. In some organizations, including those with zero data retention or customer-managed encryption keys, connector skills load without a scan once an Owner turns on the **Skills over MCP** setting. Scanning also has limitations, such as file types it can skip, so add only servers you trust.